A recipe site publishes whatever text its Python worker has received from Claude when the streamed request stops. One morning a lasagna recipe goes live ending halfway through step four, because the connection dropped.

When a Claude API stream is interrupted, the content received may be incomplete. An application should handle partial responses and set timeouts appropriate to its own use. For the recipe worker, that means publishing only after the Python SDK's stream has delivered the full message, and treating a lost connection as an unfinished draft.

```python
try:
    with client.messages.stream(
        model="claude-opus-5-6",
        max_tokens=64000,
        messages=[{"role": "user", "content": "Write a lasagna recipe"}]
    ) as stream:
        final_message = stream.get_final_message()
    publish(final_message)
except anthropic.APIConnectionError:
    print("Connection lost. Please retry.")
```

`publish` is the site's own function. The team also picks a timeout that suits how long recipe jobs may run.